**Does the log for a Claude Meetings assistant start say anything about whether external people were invited?**

Check `invite_audience` on the `meeting_assistant_started` activity, available through the Compliance API at GET `/v1/compliance/activities`. The field reports what the calendar invitation said about who was invited to the meeting. It takes one of five values: `verified_internal`, `has_external`, `unknown`, `not_checked` or `unspecified`. For your question, `has_external` is the value to search for. Keep in mind that the field describes the invitation. It is separate from `attested_internal`, a boolean on the same record that says whether the member's app stated that everyone in the meeting belongs to the organization.